**Q: My understanding is that assigning a phone number or calling plan to a user in Zoom is listed only under the admin scope. Is that correct?**

No. The classic scopes reference in the Zoom plugin's `oauth` skill (`anthropics/knowledge-work-plugins`) lists those APIs under the non-admin scope `phone:write` too. That scope is associated with "Assign a phone number to a user" and "Unassign a phone number". For calling plans, it has "Assign calling plan to a user", "Update user's calling plan" and "Unassign user's calling plan". It also includes "Update a user's profile" and "Update a user's profile settings", plus the APIs to add, update or delete a user's shared access setting. The reference describes `phone:write` as "View and manage your phone information".